Any Amazon Bedrock customer can choose among six Claude models on the `bedrock-mantle` endpoint. Two are Fable models: `anthropic.claude-fable-5-1` (Claude Fable 5.1) and `anthropic.claude-fable-5` (Claude Fable 5). Two are Opus models: `anthropic.claude-opus-4-8` (Claude Opus 4.8) and `anthropic.claude-opus-4-7` (Claude Opus 4.7). The remaining pair is `anthropic.claude-sonnet-5` (Claude Sonnet 5) and `anthropic.claude-haiku-4-5` (Claude Haiku 4.5). Claude in Amazon Bedrock labels the access level of these six as Open.